**What happened to existing MCP SDKs when tiers were proposed**

Maintainers and users of Model Context Protocol (MCP) SDKs that already existed faced no breakage from the introduction of tiers, because those SDKs keep working. Being classified as Tier 1, Tier 2 or Tier 3 was something to opt into at first, and SDKs already in the ecosystem were given a grace period in which to reach a tier. These assurances made up the backward compatibility terms of SEP-1730, the SDKs Tiering System proposal dated 2025-10-29.